`conversationId` sets the OpenTelemetry conversation ID for a single call in the Anthropic TypeScript SDK. It goes inside an `openTelemetry` object in the request options, which are the second argument to a method such as `client.messages.create`. It is not part of the request body, the first argument that holds `model`, `max_tokens` and `messages`.

```typescript
const message = await client.messages.create(
  { model: "claude-opus-5-6", max_tokens: 1024, messages: [{ role: "user", content: "Hello, Claude" }] },
  { openTelemetry: { conversationId: "conv_42" } },
);
```